A procurement officer must draw up criteria for choosing among several language models and wants to see how another large company ranked its priorities. SK Telecom (SKT) provides a model list. According to Anthropic's case study, SKT evaluated multiple large language models (LLMs) and selected Claude on three requirements: brand safety, natural communication abilities, and the performance of the Amazon Bedrock integration. Brand safety came first. Eric Davis, Head of AI Tech Collaboration Group at SKT, put it this way: "For us, brand safety is crucial—anything that tarnishes the brand is just a no-go. Anthropic's huge focus on safety really stood out." The officer can copy the order into his draft as SKT's own ranking, with safety for the brand first, communication second, and performance on Amazon Bedrock as the final point.